**Reading the object returned after revoking a key**

A JSON object with `"type": "api_key"` is what the sample success response shows when a Claude API key is revoked. Besides `type`, it has the timestamps `created_at` and `expires_at`, the nested objects `created_by`, `principal` and `scope`, and the string fields `id`, `key_type`, `name`, `partial_key_hint` and `status`. This example 200 body belongs to the beta Revoke API Key endpoint, `POST /v1/organizations/api_keys/{api_key_id}/revoke`, whose return type is `BetaAPIKey`.